Suppose Claude, working in a Slack channel through Claude Tag, tries to download a source archive, call the GitHub API, or read a private repository that no admin granted to that channel. In an Anthropic-hosted environment, the attempt is refused. A plain git clone of an ungranted public repository is different and may still succeed without any credential. The component that enforces these repository grants is Claude Tag's GitHub proxy.